A holding company's developer writes one Claude reporting job and reuses it everywhere. It breaks spend down by subsidiary and by team. The job works at headquarters, yet it fails outright when a subsidiary runs it with its own key.

Most inapplicable dimensions in the Usage and Cost Analytics API (beta) quietly come back `null`, but these two raise errors. The `organization_id` dimension and its filter, written `organization_ids[]` in curl and `organization_ids` in the Python SDK, return an error for every caller except a parent organization's key. Separately, `rbac_group_id` returns an error when teams aren't available to the organization.

The fix is to run the cross-subsidiary report with a `read:analytics` key created at the parent organization level. A subsidiary's own job should omit `organization_id`, and it should request `rbac_group_id` only where teams are available.